**Briefing for Chamelio admins: the Claude connector**

*Your part.* The Chamelio connector, listed on the Claude marketplace, depends on Chamelio's MCP (Model Context Protocol) feature. That feature is switched on by the organization's Chamelio admin, so people who want to use Chamelio in Claude need the admin to enable it first.

*Whose identity the tools use.* Each tool in the connector runs as the Chamelio user who is signed in. When a team member asks Claude to do something in Chamelio, the action is performed as that team member.

*What Claude can start.* Claude can begin a new workflow run in Chamelio, with a request for a non-disclosure agreement (NDA) as the example Chamelio gives. Before the run begins, Claude confirms the values with the user.

*What Claude can retrieve at the end.* For workflows that have been completed, Claude can get links for downloading the signed documents.

*What the connector does not do.* According to Chamelio's listing, there are four actions on contracts that the connector never takes: approving, signing, editing and deleting. Taken together with the two capabilities above, this means Claude can open an NDA request and later fetch the download link for the signed result, while the approval and the signature in between are not actions the connector performs.